The manifest build script in the claude-for-msft-365-install plugin treats two kinds of `access_policies` problems differently. `access_policies` is the JSON list of allow/deny statements that controls features of the Claude Office add-in. If the value isn't valid JSON, the script rejects it. If the JSON is valid but an individual statement doesn't fit the statement grammar, the script warns about that statement rather than rejecting the value. An identifier with no operator is one such case, since the grammar requires exactly one:

```json
{ "type": "mip_label_guid" }
```